The indexing lag of the Compliance API Activity Feed, the delay before an activity can be queried, is usually 1 minute. Any Security posture activity can take longer than that and become queryable with a `created_at` that already lies in the past. An integration that only moves forward, whether by a cursor or by an advancing `created_at.gte`, never sees an activity that arrives this way.